# Decision guide: which way to start a Claude Cowork project

Claude Cowork offers three ways to create a classic project, a workspace that keeps related tasks together with their own files, context, instructions, and memory. All three appear after clicking "+" (or "New") in Projects, which sits in the left navigation panel or, in the new look, on the "Projects" tab of the library. The right choice depends on where the material lives today.

**Nothing exists yet.** Choose "Start from scratch", which sets up a new folder with instructions and files.

**The material is in a Claude chat project.** Choose "Import from project" and locate it through the "Search projects in Chat…" field. Once you have named the new project, picked a save location on your computer, and clicked "Create", the chat project's files and instructions are transferred into a new Cowork project. Bulk upload is not supported, so you select one chat project per import.

**The material is in a folder on your computer.** Choose "Use an existing folder", and that folder becomes the project's context. You then supply a name, a save location on the computer, instructions, and any extra files before clicking "Create".

**You want to continue on another device.** New Cowork projects are saved to your Claude account, so they can be picked up elsewhere. Check your plan before relying on this with the folder route. On Team and Enterprise plans without Chat and Cowork unified (the combined chat and Cowork experience), a project made from an existing folder isn't saved to the account and remains on the computer where it was created.